A developer at a publishing house is writing a screening service for editors' requests to Claude. He wants to know what moments it will be called at, and in particular how to see a request before the model starts on it.

Inference hooks, available to Claude Enterprise organizations, call an AI security server (the organization's or its vendor's HTTPS service that returns allow or deny verdicts) on three hook events: `prompt`, `tool_call` and `file`.

The event he wants is `prompt`. It fires once for each governed inference request, before inference starts, so a deny keeps the request from reaching the model. It needs the **Check prompts and tool calls** setting, which is on by default. The other two events have additional switches: `tool_call` also needs **Validate tool calls**, and `file`, part of the beta file checks, needs **Check files**.